Path and Cutting data basis are two columns on each operation row of the internal sheet in the Claude for Manufacturing plugin's quote-build skill. Path records how the hours were obtained and takes one of five values: routing, actuals, CAM path, feature path or first principles. Cutting data basis records where the cutting data came from and is `plant_library`, `estimator_entered`, `fusion_default` or n/a.